The aia-generation skill in Anthropic's claude-for-legal AI governance plugin (ai-governance-legal) includes four intake questions under "Inputs and data." Claude asks what data the AI takes in, and whether that includes personal data and whose. It asks whether the model was trained on the company's data or is a foundation model with no company-specific training. Finally it asks where input data goes, specifically whether it leaves the perimeter to a third-party model API.